**List Bundle Targets (Claude Tag API, beta)**

List Bundle Targets is an endpoint of Anthropic's beta Claude Tag API that returns the Slack channels and Slack workspaces a Bundle is attached to. Each such attachment is a Bundle Target. Results are ordered newest first by `created_at`. The list is limited to channels and workspaces that the organization owns, and a Bundle attached to anything else has no Bundle Target for it.

```
GET /v1/organizations/claude_tag/bundles/{bundle_id}/targets
```